**Q: A snippet I copied for calling Claude from Java uses `GoogleCredentials`, but the imports were cut off. Is it `com.anthropic.client.GoogleCredentials`?**

It isn't. The class is in the package `com.google.auth.oauth2`, outside the `com.anthropic` namespace that the Anthropic Java SDK uses for its own types. The line your snippet lost is this one:

```java
import com.google.auth.oauth2.GoogleCredentials;
```

`com.anthropic.client` is where `AnthropicClient` is found, so a file can easily import from both packages. While you repair the snippet, check the build too. Using Claude through a cloud platform calls for the matching artifact, such as `anthropic-java-vertex` or the beta `anthropic-java-google-cloud`, added next to `anthropic-java` at the same version.